Mei-Ling reviews more Ruby than she writes. As the senior engineer on a logistics team, she spends afternoons in long files by other authors, and her difficulty is simply reading them: telling kinds of names apart and getting irrelevant blocks out of view.

Among the features of the Ruby LSP plugin for Claude Code are three meant to help people read and understand Ruby code more effectively. The first is semantic highlighting, which marks code according to what each name means. The second is inlay hints, small annotations shown alongside the code. The third is folding ranges, which identify blocks that can be collapsed. Mei-Ling gets them by installing the plugin, having Ruby 3.0+ available, and adding `gem 'ruby-lsp'` to the Gemfile or running `gem install ruby-lsp`.